# Field guide: clues in a Claude 401 or 403 beyond the status code

Access refusals from Claude often come with a clue, either in the message text or in the circumstances of the call. The four clues below each narrow the search.

**Clue: the last words of a CORS message.** The Claude API rejects blocked browser requests with a 401 that begins `CORS requests are not allowed for this Organization`. If it goes on with `because of custom retention settings`, a data retention arrangement is responsible, such as zero data retention (ZDR). The wording `because of its settings` covers all other settings that block browser requests. In both cases the request has to come from your own back end.

**Clue: the call went through Google Cloud.** With Claude Models on Google Cloud (Anthropic managed), a request passes Google Cloud's check before it is forwarded to Anthropic. A 401 can therefore stem from Google Cloud credentials. For a 403, confirm that the project has `claude.googleapis.com` enabled and that the caller holds an IAM role allowing the request.

**Clue: the word `UNKNOWN`.** On that same Google Cloud offering, a 403 stating `Permission 'UNKNOWN' denied` changes the diagnosis. The route is one that Google Cloud does not provide, so editing IAM roles is wasted effort and the request path deserves the attention.

**Clue: the conversation has a history elsewhere.** A user of Claude Code, or an application built on the Claude Agent SDK, can receive a 403 on continuing a conversation from another organization.